**The `settings` parameter of Set Up Slack Channel**

`settings` is an optional object in Claude Tag's beta Set Up Slack Channel request (`POST /v1/organizations/claude_tag/slack_channels`). It can hold `enabled`, `environment_id`, `guest_policy`, `instructions`, `model` and `reply_mode`, and it is applied as Update Slack Channel applies it. Setting the channel up and applying `settings` are two steps. If the second is refused, the response is the refusal, the channel remains set up with every setting unset, and the error gives the channel's identifier in `details.slack_channel_id`.

```json
{
  "slack": {"channel_id": "C0456EFGH", "workspace_id": "T0123ABCD"},
  "settings": {"enabled": true, "reply_mode": {"type": "mention_only"}}
}
```